Release Autopilot is a skill in the LaunchDarkly plugin for Claude, described in the plugin's marketplace listing under CodeControl, the group of skills concerned with feature flags and releases. It turns on GitHub auto-flagging and auto-releasing. The skill has a second job as well: when a pull request wasn't classified, it explains why.